A revenue figure in a meeting brief looks odd to Tomás, a sales engineer, and he wants to see the raw material that the brief was built from before he repeats the number to a client.

The brief came from the Sales / Business Development tear sheet in the partner-built S&P Global plugin (anthropics/financial-services on GitHub). Its reference file tells Claude to write each query's results to disk immediately, so there are four places to look:

```
/tmp/tear-sheet/company-profile.txt   Query 1: company profile
/tmp/tear-sheet/financials.csv        Query 1: raw financials
/tmp/tear-sheet/earnings.txt          Query 2: strategy and earnings
/tmp/tear-sheet/relationships.txt     Query 3: relationships and news
```

For the revenue figure, Tomás opens `financials.csv`, where Query 1's raw financials go. A claim about the CEO's priorities would trace to `earnings.txt`, and a named customer or competitor to `relationships.txt`.